# Briefing: the exposed surface of a commerce-agents deployment

**Audience:** engineers preparing to run a shopping or merchant agent built on the anthropics/commerce-agents reference packages.

**Where the rules are written:** the commerce-trust-safety skill, one of the skills in the commerce-builder plugin for Claude Code, sets out what the reference agents enforce in code. Its group titled "Refuse in the result, and keep the surface fixed" deals with three matters: the form a refusal takes, how the set of tools is decided, and how the MCP servers bind. This briefing covers the last two, which are rules 17 and 18.

**Tools the agent gets (rule 17).** Configuration determines the tool list. Three mechanisms are involved:

- The `enable_web_search` setting adds the web search tool. Its default is off, so an agent whose config leaves it alone has no such tool.
- The SDK runtimes use an allow-list made of the registered tool names.
- The manifests switch tools on individually, one at a time.

**Where the MCP servers listen (rule 18).** The reference MCP servers bind to loopback, the interface reachable only from the same machine. One exception exists: an environment variable may state that an authenticating gateway sits in front of the server. The function `enforce_local_only_bind` in `commerce_common/mcp_server.py` enforces this.

**Before launch:** decide whether the agent should search the web and set `enable_web_search` to match, confirm which tools each manifest enables, and leave the MCP servers on loopback unless an authenticating gateway is actually in front of them.